A math teacher has just finished being interviewed by an AI about his job and priorities. The chat is long and rambling, far too unwieldy to reuse next week.

The next step of the context document exercise in Claude Academy's AI Fluency for K-12 Educators course condenses it. He asks the AI to synthesize a context document, meaning a short, reusable text that gives AI background about him. The order matters: core values lead, followed by his role, his students and his goals. He does not accept the draft as is. He reviews it, fixes whatever is wrong, and saves it somewhere he will find it again, since he will reuse and expand it throughout the course.